An intern at a car-wash subscription app is asked to find the page in the Claude Console where the company manages its own encryption keys. He reports back that no such area exists.

The area is the **Encryption keys** section, which belongs to customer-managed encryption keys (CMEK). Three things can explain its absence, and the first takes seconds to rule out:

1. The dropdown menu at the top of the Data retention page isn't set to **Organization**. Selecting **Organization** is the first step.
2. The user's role doesn't include the section.
3. CMEK isn't turned on for the organization.

If the section stays hidden after the dropdown is set to **Organization**, one of the last two causes applies. For the third, the organization's Anthropic account team turns CMEK on.